Acting on behalf of one organization's product settings in Claude for Government takes a tenant administrator three steps in the admin portal. The goal is that organization's own Config page, as distinct from the tenant-level one. First, the administrator selects **Switch to org view**. Next comes choosing the organization, and the last step is going to **Settings > Config**, which opens the Config page for the chosen organization.